Code that serves Claude Fable 5.2 in fast mode across several platforms can't build the request one way everywhere. The Claude API and both Google Cloud offerings (Anthropic managed, and Google managed at prices Google Cloud sets) take `speed: "fast"`. Claude Managed Agents needs that setting deleted, as does any platform or hosting option that doesn't list fast mode for the model. In Claude in Microsoft Foundry, on deployments hosted on Anthropic, `speed` is omitted and the request goes to a deployment of `claude-fable-5-2-fast`.